Compliance API, when it is enabled, lets an organization read data from the Claude Enterprise security center programmatically and bring it into its security tools. The security center is the Organization settings page that compares Claude settings with Anthropic's recommended configuration. When the status of one of its controls changes, an event is sent to the organization's activity feed.